**The `issuer` check in Claude Desktop's MCP sign-in**

The `issuer` in an authorization server's metadata must match that server's URL, or Claude Desktop stops the sign-in to the managed MCP server. Claude Desktop gets the value from `/.well-known/oauth-authorization-server` or from `/.well-known/openid-configuration`. A second requirement concerns the authorization endpoint, which must use `https`. Anyone who runs the MCP server, or a gateway in front of it, should verify both points.